**`organization_id` in the Anthropic Terraform provider block**

`organization_id` is an argument in the provider block of Anthropic's Terraform provider. When you manage Claude Tag, which covers Claude's settings in Slack channels and workspaces, set it to your Claude Enterprise organization's ID. Doing so is a prerequisite, along with installing the provider and supplying an Enterprise Admin API key. The Claude Tag API that the provider calls is in beta and is available to Claude Enterprise organizations only.